`attested_by` names the person behind an attestation in Security posture results from Claude Platform's Compliance API. It sits inside a control's `attestation` object, next to `state`, `attested_at` and `comment`. In an example response to a key holding `read:compliance_org_data` and `read:compliance_user_data`, every non-null `attestation` has `attested_by` filled in as an object:

```json
"attestation": {
  "state": "in_force",
  "attested_at": "2026-10-20T15:04:00.220114Z",
  "comment": null,
  "attested_by": {
    "type": "user_actor",
    "user_id": "user_01WxYzAbCdEfGhJkMnPqRsTu"
  }
}
```

The field can also be `null`, for instance when the key holds neither `read:compliance_user_data` nor `read:org_audit`.